A hiring manager messages his recruiter, Leah: "Where are we with the designer I referred last month?" Leah remembers the name but not which opening the person applied to or who still owes feedback.

With the Greenhouse plugin for Claude, the `candidate-status` skill answers this kind of question. It locates a candidate across Greenhouse applications and reports the req (the job requisition), the status, and the stage in the form "stage k of n", such as the second of five. It gives the days since activity, the scorecards that are in, and those started but not submitted. It also says what is next, whom to ask, and when the next interview is. From that, Leah can tell the manager where the designer stands and who needs a follow-up.